**How to write tool helper code for the Anthropic Python SDK**

These steps apply the conventions in the CLAUDE.md contributor guide of `anthropics/anthropic-sdk-python` to hand-written tool code under `lib/tools/`.

1. **Decide what the module exposes.** If users import from it, as they do from `lib/tools/mcp.py`, leave the underscore off public API names only, and list those names in `__all__`. Give a `_` prefix to the remaining module-level helpers, constants and TypeVars. Names that you import keep their spelling.

2. **Put behavior on the object.** When a function has one clear primary argument that is an instance of an SDK class, make it a method: `tool.to_dict()`, not `tool_to_dict(tool)`. When a helper is called only from classes that share a base, make it a private method on that base.

3. **Return the generated type.** Most of the SDK is generated from the OpenAPI spec, and a helper should return the concrete generated param type, as in `to_dict() -> BetaToolParam`. A spec change then shows up as a type error. Derive lists from the generated types too, and pin each with a tripwire test, one that fails when code generation adds something the list misses. `test_binary_media_types_track_generated_api_types` is an existing one. Mark any discriminated union with `UnionDiscriminator`, as the generated models do.

4. **Report expected failures with `ToolError`.** The tool runner sends that error to the model as an `is_error` result.

5. **Name the failures that repeat.** An error raised from several places gets its own subclass of `ToolError`, one per failure, instead of a message-format constant with a `make_error()` helper. A message used once can stay inline. Where errors form a family, the family gets a subclass, with `WorkloadIdentityError` as the guide's example.